Sam, a freelance mobile developer, opens one Claude Code session in the morning and uses it all day. He fixed a crash before lunch, then began an unrelated settings screen in the same conversation. By afternoon his usage is rising faster than the small edits seem to justify.

The cause is old context, meaning the earlier conversation that the session still carries. It keeps counting toward usage, because Claude re-reads the discussion about the crash on every turn, even though it has nothing to do with the settings screen.

Sam assumed automatic cleanup would handle this. Claude Code does have auto-compaction, which summarizes the session's history. By default on most current models, it runs once context nears 400K tokens, and usage can climb a lot before that point. Running `/clear` between unrelated tasks drops the old history sooner.